**Search checklist: five strings to hunt down before running on `anthropic` Python SDK 1.x**

Each item names something to search for in a Python project leaving 0.x and says what to do with the hits.

1. **`Transport` and `Proxies`.** The SDK no longer exports its own aliases for HTTP types. Take them from `httpx2`, the maintained `httpx` fork that 1.x runs on: `httpx2.BaseTransport` for `anthropic.Transport`, `httpx2.AsyncBaseTransport` for `anthropic._types.AsyncTransport`, and `httpx2.Proxy` for either `anthropic.ProxiesTypes` or `anthropic._types.ProxiesDict`.

2. **`READ_MAX_BYTES`.** In `anthropic.lib.tools.agent_toolset` this constant is now called `DEFAULT_MAX_FILE_BYTES`. Update the import and every use, because the old spelling breaks.

3. **`_PROMPT`.** Hits on `anthropic.HUMAN_PROMPT` or `anthropic.AI_PROMPT` have nothing to be renamed to. Both constants were removed without a replacement, so mark those call sites for real rework.

4. **`.parse(`.** Inspect each `messages.parse()` and `beta.messages.parse()` call for a `stream` argument, which 1.x removed. Strike out `stream=False`. Move a `stream=True` call, which never streamed in the first place, to the `messages.stream()` helper, where the same structured-output types are supported.

5. **`body=`.** On `client.get`, `client.post`, `client.put`, `client.patch` and `client.delete`, this argument is now always serialised as JSON. A raw `bytes` payload or an upload iterator belongs in `content=`:

```python
client.post("/v1/example", content=b"raw payload", cast_to=httpx2.Response)
```

Once 1.x is installed, `pyright` or `mypy` flags nearly all required edits, which makes its output a useful second pass over this list.